`stop_reason` is the first thing to read on an on-demand compaction response (Claude API beta, header `compact-2026-09-04`), ahead of any search for the `compaction` block. The value `"compaction"` means the summary came back, and the returned message replaces the history instead of being appended. In Python, with `summary` as the response:

```python
if summary.stop_reason == "compaction":
    history = [{"role": "assistant", "content": summary.content}]
```

With any other outcome, leave `history` alone and request compaction again after the next turn.